**Q: Orbit by Postman plugin: just a server connection and nothing else?**

No, there are two components. The Claude marketplace listing for Orbit by Postman API and MCP Server names both under "What's included." One is called Orbit, and it connects to mcp.buildwithorbit.ai. The other is called discover, and it discovers APIs using Orbit's agent-friendly search, where "agent-friendly" is the listing's term for the Postman Orbit search API. So the connection you have in mind is the Orbit component, while discover is the second part, the one that returns endpoints and can generate an integration task brief for the ones you pick.